**Walkthrough: adding an ECDSA host key, then handling the warning, for Claude Desktop chats and tasks**

Marcus, a Claude for Government administrator, is preparing a Linux SSH server for the change that stops commands Claude runs in chats and tasks from connecting to servers with only older encryption. The steps are the same for Claude Desktop on third-party (3P). He runs the check with his server's name and port:

```bash
ssh -o "KexAlgorithms=-diffie-hellman-*,mlkem*,sntrup*" -o "HostKeyAlgorithms=-ssh-dss*,ssh-rsa*" -p 22 git.example.com
```

It reports `no matching host key type found`. Marcus adds a 384-bit ECDSA host key without removing the existing keys and updates the clients that pin the fingerprint. The server's `HostKeyAlgorithms` setting excludes ECDSA, so he adds `ecdsa-sha2-nistp384` to it.

The rerun prints `REMOTE HOST IDENTIFICATION HAS CHANGED`. A newly added host key can trigger this, but so can someone intercepting the connection. Had nobody recently added a key, the right response would be to leave all keys alone, trust none, and contact the security team. Since Marcus did add one, he verifies it.

The warning names an ECDSA key, so on the server itself, and not over this connection, he runs:

```bash
ssh-keygen -lf /etc/ssh/ssh_host_ecdsa_key.pub
```

A mismatch with the warning's fingerprint would mean stopping and calling the security team. The two match, so on his own computer he removes the saved key, using the host name from the warning:

```bash
ssh-keygen -R git.example.com
```

With a port other than 22, the form would be `ssh-keygen -R "[git.example.com]:2222"`. Marcus runs the check again and trusts the server only because the prompt shows the same fingerprint. The server then answers `Permission denied` with `(publickey)`, which means it needs no further change for chats and tasks.